**Questions about defaults on a self-hosted Claude Managed Agents server**

**Whose name is on the agent's commits?** The author is `Claude`, with the address `noreply@anthropic.com`. To change it, set both `git.commit_author_name` (`CMA_GIT__COMMIT_AUTHOR_NAME`) and `git.commit_author_email` (`CMA_GIT__COMMIT_AUTHOR_EMAIL`), since the two go together.

**How much Git work does a server take on?** One server carries up to `32` Git requests at once, a number set by `git.max_concurrent_transfers`, which can go as low as `1`. One push can send up to `2147483648` bytes (2 GiB). `git.max_push_bytes` changes that, with a floor of `1048576`.

**Can agents search the web and fetch pages?** Not by default. `web_tools.enabled` (`CMA_WEB_TOOLS__ENABLED`) is `false`, which keeps `web_search` and `web_fetch` unavailable. The default switches to `true` once you set another `web_tools` setting, such as `web_tools.max_content_tokens`.

**Does the agent use skills stored in a repository?** By default the server tells a session's agent to look for skills in the `.claude/skills` directory of its repositories, because `git.repository_skills` (`CMA_GIT__REPOSITORY_SKILLS`) is `true`. Anyone able to commit to that directory can instruct the agent. Turning the setting to `false` removes the server's pointer to the directory, yet an agent can still come across a skill while listing files and then follow it.

**How long can a skill's name and description be?** The `name` in a `SKILL.md` file can run to `64` characters, and `skills.max_name_chars` can raise that as far as `255`. The `description` can run to `1024` characters, under `skills.max_description_chars`.

**Where do the changes go?** Put them in the server's YAML settings file: `compose.config.yaml` for Docker Compose, or the server Helm chart's `server.config` value for Kubernetes. Then restart the servers.